**Reporter and maintainer: two sides of a vulnerability report**

Anthropic's article "Preparing your security program for AI-accelerated offense" advises both the person who sends a vulnerability report and the open-source maintainer who receives it.

| | Reporter | Open-source maintainer |
|---|---|---|
| Main task | Follow six rules for a quality report | Publish a `SECURITY.md` file |
| What AI changes | A model may have found the bug or drafted the report | AI-assisted scanning brings more reports than before |
| What to be open about | AI involvement, in the first line | Who to contact and what to expect |
| If a report is declined | Makes peace with the decision | Has their judgment deferred to |

The reporter's six rules are to state the bug and its impact in plain language, walk through the code path, provide a working reproduction, include a proposed patch, disclose AI involvement upfront, and defer to the maintainer's judgment.

Two of these concern the reporter's standing with the maintainer. On disclosure, Anthropic argues that maintainers will discover the AI's role regardless, so concealment costs more credibility than saying it openly. On deference, it holds that the goodwill earned by being easy to work with is worth more than winning an argument over one bug.

For the maintainer, Anthropic expects the incoming reports to be mixed, with some valuable and some automated noise. A clear intake process, set out in `SECURITY.md`, helps separate the two and signals to good-faith reporters that their effort will not be wasted.